**Starting work in a Cowork project**

*Okay, the project exists. How do I get Claude working in it, and where does the output end up? Does it forget everything afterwards?*

Select the project in the Cowork sidebar. That starts a new Cowork session in which the project's folders are mounted, meaning Claude can read and write them, and the project's standing instructions are already applied.

Any files Claude creates during the session land in the project's folders, so look for the output there. Claude doesn't start from nothing the next time, either: what it learns during the session is saved to the project's memory, a store that belongs to that project and persists across sessions.